A developer building a recipe-suggestion app signed in through the browser with `ant auth login`, yet Anthropic's `ant` command-line tool for the Claude API keeps authenticating as something else. Months earlier, she had exported an API key in her shell startup file and forgotten it.

This is the most common authentication trap with `ant`. A profile is the saved login that `ant auth login` stores on disk, and a stale exported `ANTHROPIC_API_KEY` or `ANTHROPIC_AUTH_TOKEN` overrides every profile. From `ant` 2.17.0 there is one exception: a profile passed with `--profile` is not overridden.

She can confirm the cause in two places. `ant` prints a note on stderr about the override, and this command shows which credential source won:

```sh
ant auth status
```

If the output points to the environment variable, unsetting that variable lets the profile take effect.